**Q: After IT disabled "Allow persistent tool approvals" in Claude Desktop on 3P, our live artifacts prompt on every single tool call. Can that be avoided, and does the built-in browser change too?**

The prompting is expected. With `mcpPersistentAlwaysAllowEnabled` off, live artifacts ask at each call. The exception needs two things together: your organization provides the MCP server, and it sets the tool to `allow`.

The built-in browser splits its behavior under the same setting. Claude opens a saved private-network site without asking, but it asks before it reads that site or acts there. The key is a boolean in the managed configuration, defaults to `true`, and exists since version 1.24012.9.